A private equity analyst is looking at a sector full of small dental practices and wants one slide showing where the money goes. A colleague's template for a manufacturing supply chain doesn't seem to fit.

Step 2, industry economics, of the competitive-analysis skill in Anthropic's anthropics/financial-services repository maps how value flows, and it changes the approach with the structure of the industry. A vertically structured industry is shown as value chain layers with the typical margin at each layer. A platform or network industry is shown through its ecosystem participants and the value flows between them. A fragmented industry is examined through consolidation dynamics and the way margins differ by scale. If the analyst's sector counts as fragmented, the skill points Claude toward consolidation and margins by size, leaving the layer-by-layer view for vertically structured industries like her colleague's.